"What goes in the proxy's settings file?" asks a developer at a museum who is linking the collection catalog's MCP server to Claude Enterprise and has an empty `config` directory.

For an MCP tunnel on Docker Compose, the stack's proxy (`mcp-proxy`) reads `config/mcp-proxy.yaml`. This is the reference file with the museum's route and address range filled in:

```yaml
listen_addr: ":8080"
log_level: info
shutdown_timeout: 30s
local_tunnel_client: true
tls:
  cert_file: /data/tls.crt
  key_file: /data/tls.key
routes:
  catalog: http://10.0.12.7:9000
upstream:
  allowed_ips:
    - 10.0.12.0/24
```

The `tls` keys locate the proxy's server certificate and its key. `routes` maps names to internal server URLs, and `upstream.allowed_ips` should hold the narrowest ranges covering those servers. With `local_tunnel_client: true`, the proxy refuses unknown keys in this file, so the developer checks spelling and adds no homemade fields. The Compose file's 35-second `stop_grace_period` stays longer than `shutdown_timeout`.